**Retiring a dashboard, and maybe its data source**

Nobody at a coffee-subscription company looks at the wall dashboard of Claude activity anymore. The developer who built it is shutting it down and searches the admin settings for a separate "disable" page for the feed behind it.

The feed comes from the Compliance API, and its off switch is already familiar: the **Compliance API** toggle used during setup also turns it off.

The decision deserves a pause first. Activity and transcripts that go uncaptured while the Compliance API is off can never be recovered, even after the toggle is switched back on. If another team might want those months later, the developer can retire the dashboard and leave the toggle alone. A Claude Console organization with Enterprise Frontier Safeguards cannot switch the Compliance API off itself, so there the toggle stays locked on.